A technician at a sequencing core is checking a run before handing it to a client. Some cells yielded only a few hundred molecules while others yielded tens of thousands, and he needs to know which values are normal.

The measurement he is looking at is count depth, the total number of UMI/reads per cell. The scverse QC guidelines in the single-cell-rna-qc skill, part of Anthropic's bio-research plugin, give a typical range of 500-50,000 counts per cell and note that it varies by protocol, so he should judge his numbers with the client's protocol in mind. Cells with low counts may be empty droplets, debris or poorly captured cells. He should also look at the shape of the distribution: the guidelines list a bimodal distribution, one with two peaks, as a red flag because it may indicate that high- and low-quality cells are mixed together.